Detection power is the property of an eval (a scored set of test cases for comparing models, prompts or configurations, such as one built for a Claude API application) that determines whether it can see the effect you care about. It is separate from correctness: task design, harness, metrics and grader can all be sound while the resolution is too coarse for the decision. Check it at two moments, before the first full pass and again before round 1 of a hillclimb, the iterative loop of changing the system to raise its score.